**I moved my blocking script from `PreToolUse` to `PreSkillShellCommand`, since skills are what I care about. In auto mode that should catch all of a skill's shell commands, right?**

No, register it on both events. `PreSkillShellCommand` (Claude Code v2.1.332 or later) covers injected commands, the shell commands that run while a skill loads. In auto mode, an injected command that would otherwise need approval doesn't run during loading. Claude can run it afterward as an ordinary tool call, and that call fires `PreToolUse`, not `PreSkillShellCommand`. With your current setup, that call would never reach your script.

The gap goes the other way too: `PreToolUse` hooks don't fire for injected commands. A script meant to log or block shell commands needs an entry under each event.